The Service partners page of the Claude marketplace, at claude.com/marketplace/service-partners, is a directory of certified experts. Its stated purpose is to let an organization bring in those experts to roll Claude out across the entire organization. The directory's full list, headed "All partners", counts 420 partners, and each entry carries a short description of the firm along with its partner tier.